**Why does Claude Code keep asking me to trust our gateway?**

*I already accepted the trust prompt for our company's Claude apps gateway, yet Claude Code shows it to me over and over. Is something broken on my laptop?*

The cause is on the gateway side. The trust prompt is where you accept the TLS certificate that the Claude apps gateway presents, and a prompt that keeps coming back means that certificate is rotating per replica or per request. Your gateway administrator has two ways to fix it. One is to put a stable certificate at the ingress. The other is to terminate TLS once and run the gateway replicas over plain HTTP internally. Either way, Claude Code receives the same certificate on each connection.